# Troubleshooting: retrieval scores fell after adding Contextual Embeddings

**Symptom.** A RAG index was rebuilt with Contextual Embeddings and now performs worse. The technique, from the Claude Cookbook contextual retrieval guide of September 13, 2024, has Claude write a brief description situating each chunk in its document and embeds the two together, because chunks embedded alone often carry too little context.

**Measure both indexes the same way.** The guide's Python helper `evaluate_and_display` works with a `VectorDB` (plain chunks) or a `ContextualVectorDB` (contextualized chunks). It reads a JSONL evaluation set and prints a Pass@k table, using k values of `[5, 10, 20]` when none are given.

```python
evaluate_and_display(
    base_db, "data/evaluation_set.jsonl", k_values=[5, 10, 20], db_name="Baseline RAG"
)
```

Repeat the call with the contextual database. Each query's score is the share of its golden chunks (the known correct ones) that land in the top k, and the printed rate is the mean over all queries times 100:

```python
query_score = chunks_found / len(golden_contents)
average_score = total_score / total_queries
pass_at_n = average_score * 100
```

**Check for truncation.** Some embedding models have a fixed input token limit. A chunk with added context is longer than the chunk alone, so it may be getting cut off. If so, consider an embedding model with a larger context window.

**Check what the evaluator compares.** Matching is exact, apart from stripped whitespace:

```python
retrieved_content = (
    doc["metadata"]
    .get("original_content", doc["metadata"].get("content", ""))
    .strip()
)
if retrieved_content == golden_content:
    chunks_found += 1
```

`original_content` takes priority, and `content` is used only when that key is absent. Metadata that holds just the context-plus-chunk text under `content` will not equal the golden text, and correct retrievals will be scored as misses.